A user can step away from a lengthy task and return to find it finished, provided the app is left open in the meantime. Anthropic's product guide says Claude Cowork, which runs in the Claude desktop app, continues with a task for however long it takes. The guide's term for this capability of Claude Cowork is long-running work.